The "AI in career planning" lesson in Claude Academy's AI Fluency for Students course warns against generic AI-generated resumes and cover letters. Employers can recognize such materials immediately, which makes them ineffective. The lesson still has students use AI support for applications, on the condition that every representation of themselves remains authentic and keeps their own voice.